The project plan for a steel fabricator's internal quoting assistant budgets engineering hours and storage costs but assigns no one to ongoing review. The planner assumed that Anthropic would keep handling that.

With Enterprise Frontier Safeguards (EFS, in beta) on Claude Platform on AWS, the work moves to the customer. Anthropic Human Review is review of prompts and responses by a small, specialized team at Anthropic. The Claude Console turns it off for the workspace when EFS is saved on the Data retention page, and under EFS it is always off.

After the change takes effect, that Anthropic team stops reviewing the workspace's new prompts and responses. Reviewing Safety Cases, which Anthropic sends to the bucket selected under **Safety Case and Transcript storage**, is the fabricator's job from that point on. The plan needs named reviewers at the company.